**Can I add the wait tool only once a call turns out to be slow?**

Most of my conversations on the Claude Messages API never hit a slow tool, so I planned to insert `wait_20261101` into `tools` the first time I return a running result. Any downside?

There are two. Inserting the entry partway through changes `tools`, which invalidates the prompt cache and can also affect earlier thinking blocks. Declare the wait tool on the conversation's first request and keep it on each later request that sends `tools`:

```json
{ "type": "wait_20261101", "name": "wait", "max_wait_seconds": 600 }
```

The wait tool is the part of async tools (supported by Claude Opus 4.8 and newer models) that lets Claude pause until a slow call's result arrives. Be ready to answer wait calls from the start, since Claude can call `wait` even when no call is running.